`--resume` with a full session ID, combined with `--bg`, continues an existing Claude Code conversation as a background session:

```bash
claude --resume 1f0e2c9a-6d0b-4c11-9f39-2a77c1d4e8b5 --bg "pick up where you left off and finish the migration"
```

On Claude Code v2.1.257 or later there are two outcomes. The session may continue under the same ID, in which case `claude agents` (agent view, in research preview) shows one row for it. Otherwise Claude Code starts a copy under a new ID and prints a `note:` line explaining why it couldn't continue in place.